**How an MCP server reports that an external interaction is done**

After a user leaves for an external page through URL mode elicitation, the MCP client cannot see when that interaction ends. To let the client respond in code, the server SHOULD tell it once the interaction is completed, with a message like this:

```json
{"jsonrpc": "2.0", "method": "notifications/elicitation/complete", "params": {"elicitationId": "550e8400-e29b-41d4-a716-446655440000"}}
```

This completion notification, `notifications/elicitation/complete`, is defined in Model Context Protocol proposal SEP-1036, created 2025-07-22. The proposal shows the design as accepted; the current specification holds the authoritative requirements.